# Design note: the model behind a skill scan in Claude Desktop on third-party (3P)

Skill scanning looks for malicious content in users' skills and, in Claude Desktop 20.10192.0 or later, uploaded plugins. A scan is an inference request: the app sends the text of the files to a Claude model on the organization's own inference provider, with the credential that the user's sessions already use.

**Cost.** The organization pays its provider for each scan, and the tokens count toward the user's token limit.

**Failure.** A provider error, or a user over their token limit, can leave a scan with the result **Not reviewed**, and the saved version can't be used. After the cause is fixed, the user can click **Retry** on the skill's or plugin's page. Claude Desktop 20.12914.0 or later also retries by itself when the user opens the list of skills or plugins, after a wait that grows from 10 minutes to a day.

**Model choice.** Detection quality depends on the model that scans. Claude Desktop picks from the organization's model list in this order: Opus, Sonnet, Haiku, then another model.

**Large content.** One of the models that allow larger skills handles a skill with a text file over 100 KB, or a skill or plugin whose text totals over 400 KB. If the list has none, Claude Desktop 20.12914.0 or later has the usual model scan the plugin in parts.

**Custom IDs.** Where model IDs lack "opus", "sonnet", or "haiku", set `anthropicFamilyTier` to one of those values on the `inferenceModels` entry that should run scans. That model then also stands in for its tier in tasks and Code sessions.